The prebuilt toolset of Claude Managed Agents (beta) has the type name `agent_toolset_20260401`. One `tools` entry of that type equips an agent with bash, file operations, web search and more. Options for individual tools go in the entry's `configs` list, where an object identifies a tool through `name` and switches it with the `enabled` flag. This Python value keeps the toolset and turns off web fetch:

```python
tools = [
    {
        "type": "agent_toolset_20260401",
        "configs": [{"name": "web_fetch", "enabled": False}],
    },
]
```